The general counsel of a regional building supplier has a collection letter she has refined over years. She wants new drafts to look like it, down to the closing and the markings at the top.

The `/demand-draft` skill in the litigation-legal plugin of Anthropic's claude-for-legal repository starts template selection with this kind of letter. It tells Claude to open `~/.claude/plugins/config/claude-for-legal/litigation-legal/CLAUDE.md`, go to Demand-letter practice, and check the seed-doc table for the demand type named in the intake. A seed doc is an example letter that the team has provided for a demand type.

If the table lists one, Claude is told to read it and match its structure, tone, signature block, privilege markings and typical section ordering. In the skill's words, "The seed doc is the template." Its built-in skeletons are used only when no seed doc exists for that type.